**Q: I was told Claude account login is generally available now, so I can hard-code everything and ship. Correct?**

That's mistaken. Signing in with Claude is a Beta Service, which means prerelease software. Anthropic provides it under your agreement with Anthropic, such as the Commercial Terms of Service, together with the Service Specific Terms. Two warnings come with that status. First, its endpoints, parameters, and behavior can change during the beta, so values that you hard-code today may need updating. Second, it might not be suitable for production use, which you should weigh before you ship it to customers.